**`context.fetch` and `context.log`**

`context.fetch` and `context.log` are two methods of `ActionContext`, the object that action handlers receive in Anthropic's Email Agent Demo. `context.fetch(url)` gives an action access to external APIs. `context.log(message, level)` writes entries that are visible in the server logs, with a level of "info", "warn" or "error".

```typescript
const response = await context.fetch("https://api.example.com/data");
const data = await response.json();

context.log("Info message", "info");
context.log("Warning message", "warn");
context.log("Error message", "error");
```